**Code review: an agent update that lost a tool set and a geo pin**

The change under review updates a Claude Managed Agents agent. The author wanted to attach one more tool and restate the model. The agent was saved earlier with several tools and this model object, where `inference_geo` pins the geography serving model requests and `effort` sets the effort level:

```json
{"id": "claude-opus-5-6", "effort": "high", "inference_geo": "us"}
```

The proposed `POST /v1/agents/{id}` request sends a `tools` array holding only the new tool, plus this field:

```json
{"model": {"id": "claude-opus-5-6"}}
```

**Comment 1: `tools` is not merged.** The array fields `tools`, `mcp_servers` and `skills` are swapped out in their entirety. A one-item array leaves the agent with one tool, so send the existing entries together with the new one. Also guard against passing `null` or `[]` by accident, because either value empties the list.

**Comment 2: the geo pin disappears.** A supplied `model` object replaces the stored one. With no `inference_geo` in it, the `"us"` pin is cleared.

**Comment 3: `effort` survives, in this case.** It is the only `model` field exempt from full replacement. Because the `id` is still `claude-opus-5-6`, the stored `high` level remains. Had the `id` changed, the missing `effort` would have reset to the new model's default.

**Suggested fix.** Remove `model` from the request. Fields omitted from an update are preserved, so the model, its effort and its pin all stay as stored.